Group mappings determine seat assignment for Claude Enterprise users who are provisioned through SCIM, the directory sync from an identity provider. With mappings in place, seats are assigned automatically based on them. If no group mapping is configured, SCIM-provisioned users default to the highest-available seat tier. After a sync, seat types can be checked in Organization settings → Organization and access.